PNG, JPEG, GIF and WebP are the image formats whose dimensions Claude Code can verify straight from the file header, with no decoding required. That ability matters when image processing is unavailable. If Claude Code also fails to read an attached image's dimensions from its header, it displays an `Unable to resize image` error saying that image processing is unavailable and asking for a conversion. Saving the picture in any of those four formats and reattaching it is the fix for that version of the message.